`IVideoSDKVector<IZoomVideoSDKUser*>*` is the list type delivered to user callbacks in the Zoom Video SDK for Windows, as the Zoom plugin's session join example shows. `onUserJoin`, `onUserLeave`, `onUserVideoStatusChanged` and `onUserAudioStatusChanged` each receive one, named `userList`, and walk it with `GetCount()` and `GetItem(i)`. The video callback does this:

```cpp
for (int i = 0; i < userList->GetCount(); i++) {
    IZoomVideoSDKUser* user = userList->GetItem(i);
    bool isOn = user->GetVideoPipe()->getVideoStatus().isOn;
}
```

The audio callback reads mute state with `user->getAudioStatus().isMuted`.